Following his team's dotted naming habit, Kwame keyed an internal server `my.server` in the `mcpServers` option of his Claude Agent SDK app. He allowed `mcp__my.server__list_issues`, and the tool remains off limits to Claude.

MCP (Model Context Protocol) tool names follow the pattern `mcp__<server-name>__<tool-name>`, but characters in the server name such as `.` and spaces are replaced by `_`. The `list_issues` tool of the server keyed `my.server` is therefore:

```typescript
allowedTools: ["mcp__my_server__list_issues"]
```

A second naming rule matters if Kwame's team later ships the server inside a plugin. For a server that a plugin provides, `<server-name>` takes the plugin-scoped form and starts with `plugin_`. To confirm an exact spelling in either case, he can look at the `tools` array in the `system` init message once the server has connected.